To build a preview of a company's results before it reports, with scenarios, the equity-research vertical plugin in Anthropic's Claude for Financial Services repository (`anthropics/financial-services`) offers a slash command whose argument is the company's ticker. The hint for that argument is written in the command file's front matter as:

```yaml
argument-hint: "[company ticker]"
```

That command is `earnings-preview`, and the same front matter describes it as "Build a pre-earnings preview with scenarios".